A project manager at an events agency is planning a page that runs Zoom diagnostics before a webinar. His schedule sets aside time to obtain a client ID and secret from Zoom Marketplace first, and he asks the developer whether work on the Zoom Probe SDK has to wait for that step.

For the core diagnostics, it does not. The environment variables hub of the Zoom plugin, found in the anthropics/knowledge-work-plugins repository, notes: "Probe SDK core diagnostics do not require Zoom OAuth/Marketplace credentials." The statement is limited to the core diagnostics.

The hub's table is consistent with this. The keys it lists for the Probe SDK are `PROBE_JS_URL` and `PROBE_WASM_URL`, taken from self-hosted assets or bundler output paths, and `PROBE_DOMAIN` and `PROBE_CONNECT_TIMEOUT_MS`, taken from product policy and the diagnostics configuration. None of the four is located in Zoom Marketplace.